The Step 2 bakeoff in Run 1 of the Claude Code Migration Kit compared two translations of toml 0.10.2 code from Python to TypeScript, one by a translator following the rulebook and one by a native translator. It found 14 material differences. The rulebook was right in 9, the native translation in 2, both were defensible in 2, and both were wrong in 1. The bakeoff also flagged 9 rulebook silences, and 10 amendments were applied at the gate.